Priya builds the C# backend of a reseller's Claude-based product. When a message request is turned down over money matters, her code files it under "unknown failure", and the finance team cannot tell a spending cap from a billing permission problem.

She should move to version 13.10.0 (2026-11-17) or later of the Anthropic C# SDK, which added several billing items:

- the `contract_spend_limit_reached` error code on messages
- the `user_profile_billing_not_authorized` error code
- error codes for linked billing refusals
- support for the `billing_policy` request parameter, in beta

With the codes available, Priya can sort failures by the `ErrorCode` property that `AnthropicServiceException` has had since 13.5.0 (2026-11-04). Version 13.10.0 also added webhook events for external key failure and recovery, so a webhook receiver can react when an external key fails and when it recovers.